A furniture maker's assembly-help bot is moving to Claude Platform on AWS, while its sister brand runs on Claude Models on Google Cloud (Anthropic managed). After a manual was deleted by mistake, both teams want a history of file requests for troubleshooting.

On these platforms, Files API requests are audited through the cloud provider's logs, and each team must turn them on:

- **Claude Platform on AWS:** AWS CloudTrail data events.
- **Claude Models on Google Cloud (Anthropic managed):** Data Access logs in Cloud Audit Logs.

The Google Cloud team has one more step. Data Access logs can miss actions taken in the Claude Console, such as a colleague deleting a manual there by hand. To cover those, the organization turns on the Compliance API and reads its Activity Feed, which records nothing from periods when the Compliance API was off.